A finance manager wants a rough idea of which Claude projects drive overage charges and has been splitting the amount by headcount.

Get Project Usage, the beta Claude API endpoint `GET /v1/organizations/analytics/projects` (Claude Enterprise plan, `read:analytics` key scope, new projects experience), returns `estimated_overage_spend` for each project. It takes each member's daily post-discount, pre-credit metered overage spend on each product the sessions billed under, and allocates it across that member's projects in proportion to the list price of their sessions' requests in each. The value is a decimal string in the minor unit of `currency`, so `"1250"` in USD is $12.50. With `starting_date` (rollup mode), it is the window's sum.

It is an estimate, not a billing number, and usage outside a project is not represented. The field is null when spend reporting is not enabled for the organization or spend data is temporarily unavailable.